During code review, a team lead sees that a junior developer copied a Zoom chat URL out of a sample workflow. She asks where the path came from and which file the team should trust for path names.

The Zoom plugin for Claude draws this line in the Chatbot API reference of its rest-api skill, chatbot.md. That file states that its endpoint methods and paths are generated from the official Zoom API Hub `paths` object, the part of the OpenAPI document that lists them. It is meant for endpoint discovery and inventory.

The skill's `examples/` folder has a different job. The reference says: "Use `../examples/` for orchestration patterns, not as the canonical source of path names." So the junior developer can keep the example as a pattern for orchestrating calls, and should verify each method and path, such as `POST /im/chat/messages`, against chatbot.md.